**Q: We let people outside our company into some Claude artifacts by email invite. Which activity types cover that, and whose organization do they show up under?**

Four activity types in the Claude Compliance API track artifact invitations for people outside the organization: `claude_artifact_invite_created`, `claude_artifact_invite_accepted`, `claude_artifact_invite_revoked` and `claude_artifact_invite_role_updated`. Every one of them is recorded in the organization of the artifact's owner, including the acceptance, which the outside person performs. To list only these events, repeat the `activity_types[]` query parameter:

```
GET /v1/compliance/activities?activity_types[]=claude_artifact_invite_created&activity_types[]=claude_artifact_invite_accepted&activity_types[]=claude_artifact_invite_revoked&activity_types[]=claude_artifact_invite_role_updated
```

That filter cannot be combined with `exclude_activity_types[]` in the same request.